Resources, in Claude Managed Agents (beta), are the things attached to a session: files, GitHub repositories and memory stores. Their type names are `file`, `github_repository` and `memory_store`. In the TypeScript SDK, an uploaded file is attached through the `resources` array at session creation:

```ts
const session = await client.beta.sessions.create({
  agent: agent.id,
  environment_id: envId,
  resources: [
    { type: "file", file_id: file.id, mount_path: "/data.csv" }
  ],
});
```